"Formal versioning status and SDK deprecation cycle (direction agreed, mechanics TBD)" is what the Model Context Protocol (MCP) Core Maintainers recorded when they met on April 1, 2026. That entry confirmed a direction that maintainers had agreed one day earlier, on March 31, 2026, at their meeting in NYC. These two meetings are cited as the consensus behind SEP-2596, the Specification Feature Lifecycle and Deprecation Policy created on 2026-04-17.